The Claude bill at a real estate listings site jumped last month, and nobody knows which of a dozen API keys caused it. Some keys may be leftovers from finished experiments. A developer has started adding spend logging to every service.

The Developer Console gained views for this on December 4, 2024. The Usage and Cost pages added the ability to group by API key, which shows each key's share. The API keys page gained two columns, **Last used at** and **Cost**, along with sorting by any column. Sorting by **Cost** surfaces the expensive key, and sorting by **Last used at** reveals the idle ones.

If the costly key belongs to a tool-calling feature, the Console Workbench is a place to try a revised prompt: it added support for tool use on November 20, 2024.